Rosa runs a two-truck landscaping company and is thinking about adding irrigation installs. She has tried asking an AI chatbot about it, but she can't tell whether the answers are worth acting on. The researching-with-AI lesson in Claude Academy's AI Fluency for Small Businesses course fits her problem, because it covers both halves of the job. The first half is Description: crafting effective prompts that direct AI to gather and synthesize information relevant to her small business. The second half is Discernment: evaluating the AI-generated research for accuracy, relevance and appropriateness before she acts on it. By the end of the lesson, Rosa should be able to write a prompt aimed at her irrigation question and then test the answer against those three criteria before she spends any money.